**Questions and answers: meetings and client material in Claude for Financial Advisors**

Claude for Financial Advisors is an Anthropic plugin whose skills are ready-to-run advisor workflows for Claude Cowork.

*What does `/pre-meeting` put in its prep document?*
Built for a client review, the document holds a snapshot, relationship signals, open items, a portfolio review, planning topics, an agenda and talking points.

*Which connectors carry client context?*
Connectors link Claude to third-party systems. Wealthbox provides client records and meeting history. Zocks passes on profiles, goals, life events and commitments captured from conversations. Jump supplies meetings, documents and tasks, and Nevis draws on meetings, documents and communications. FINNY covers prospecting campaign results and prospect lists.

*Where can research come from?*
BlackRock brings Advisor Center's analytics, model portfolios and research resources. Capital Group, Franklin Templeton, Invesco, MSCI and Vanguard contribute research, fund information or analytics.

*What happens to a transcript in `/post-meeting`?*
A transcript or other meeting artifact becomes a CRM (customer relationship management) note, with the action items and opportunities the skill heard and a link to any research piece that was named. Everything appears in one batch for approval. The approved items are written, and the skill offers to file the record.

*Can client-facing material be checked before it goes out?*
Yes. `/compliance` pre-checks it against Reg BI (Regulation Best Interest), books-and-records, antifraud and the SEC Marketing Rule, then returns a findings table, suggested disclosures and a clean redraft. It can also write a draft to the checklist's standard and review that the same way.